**Q: Does the WeInc connector purchase a domain for me inside the Claude chat?**

It does not. Nothing is bought in the chat. The WeInc connector, which publishes websites from a Claude conversation, helps with domain names in two ways. First, you can ask whether a name is free and what it costs a year. Second, you can connect a domain that you already own. In that case Claude gives you the one setting to change at the place where you bought the domain, and it checks when your site is live at that address.